A technical writer pastes code blocks and bullet lists into his Claude Code prompts, keeps many sessions around, and often highlights text with the mouse in fullscreen mode. Three things bothered him: his prompts looked raw, session titles were long, and pressing Esc wiped his highlight.

Claude Code 2.1.234 changed all three. A user's own prompts now render markdown in the transcript the same way replies do, with highlighted code blocks, inline code and lists. Auto-generated session titles became short, specific names such as "Login button bug" rather than sentences restating the request, such as "Fix the login button on mobile". And in fullscreen mode Esc no longer clears a mouse text selection: it interrupts or dismisses as usual, and the selection stays highlighted.